**Q: Which companies did Anthropic feature in its September 2026 article about buying through Claude Marketplace?**

Three customers appear in it: CodeRabbit, Power Digital and ThoughtSpot. Anthropic published the article, titled "How CodeRabbit, Power Digital, and ThoughtSpot scale with Snowflake and Vercel on Claude Marketplace," on September 23, 2026. Claude Marketplace lets a company with an Anthropic commitment put part of it toward partner tools. CodeRabbit used it to expand its plan with Vercel, where its coding agents run. Power Digital and ThoughtSpot each expanded their Snowflake capacity using the Anthropic commitments they already had.